# Threshold Compaction by Model Family: Google-Managed Cloud and Both Foundry Variants

Threshold compaction lets the API summarize the older part of a conversation on its own, in the middle of an ordinary request, once input tokens reach a trigger. The feature is in beta. This overview takes one Claude model family at a time and shows where each one has Messages API support on three platforms: Claude Models on Google Cloud (Google managed), Microsoft Foundry (hosted on Anthropic) and Microsoft Foundry (hosted on Azure).

**Fable.** Claude Fable 5.2, Claude Fable 5.1 and Claude Fable 5 are supported on Google-managed Google Cloud and on Anthropic-hosted Foundry. Azure-hosted Foundry lists no Fable model.

**Mythos.** The same pattern holds: Claude Mythos 5.2, Claude Mythos 5.1 and Claude Mythos 5 appear on the first two platforms, and Azure-hosted Foundry has none. Claude Mythos Preview is a separate entry and is missing from the Google-managed and Anthropic-hosted lists as well.

**Opus.** Google-managed Google Cloud and Anthropic-hosted Foundry cover six versions: Claude Opus 5.6, 5.5, 5, 4.8, 4.7 and 4.6. Azure-hosted Foundry covers three of them: Claude Opus 5.5, 5 and 4.8.

**Sonnet.** Four versions are listed on Google-managed Google Cloud and Anthropic-hosted Foundry: Claude Sonnet 5.6, 5.5, 5 and 4.6. Azure-hosted Foundry has all of these except Claude Sonnet 4.6.

**Haiku.** This is the one family where all three platforms agree. Claude Haiku 5.5 is listed everywhere and is the sole Haiku entry. Claude Haiku 4.5 appears on none of the three.